Lessons from one agent build can be kept for the next: patterns, business rules, and evaluation approaches go into a reusable memory artifact, and teammates receive it as a shared skill so they can work from the same proven practices. Once an agent is live, its production interactions, workflow outcomes, and feedback inform the following round of improvement. Anthropic's October 2026 article gives this account of Cresta's Conductor and calls it a self-improving meta-agent.